A medical director reviewing screening results notices that some flagged items were dropped with a written reason while others passed straight through. He asks who made those calls and whether the reviewer could also have added accusations of its own.

This happens in Adjudicate, the second stage of the workflow in the fraud-detection skill from Anthropic's anthropics/healthcare repository. It follows Detect, the deterministic sweep. Findings that require judgment come from detectors D2, D4, D7 and D13, and each such finding gets one agent, which sets `status` and `adjudication.reason`. Findings from mechanical detectors auto-confirm, which explains the items that passed straight through. The stage works in one direction only: Adjudicate may dismiss or downgrade a finding, but it may never add one. The director can read `adjudication.reason` to see why a judged finding ended up as it did.